**When a Claude dream's result is whole**

The ID of a dream's output memory store can show up in `outputs` before the job is done, so seeing that ID does not mean the reorganized memory is ready. In the Claude Dreams API (beta), where a dream turns a memory store and past sessions into a reorganized memory store, only one status says that the job finished and the full result is in place. Code that polls a dream and needs the whole result waits for `status` to be `completed`.